Amara's room booking MCP server reads its key from an environment variable called `ROOMS_API_KEY`. She sets the variable in her terminal, starts the MCP Inspector to test the server's tools, and finds that the server behaves as though it has no key.

Setting the variable in the terminal isn't enough, because the MCP Inspector doesn't pass that variable on to the MCP server it starts. The fix is the `-e` flag, added at the end of the `npx` command:

```bash
npx @modelcontextprotocol/inspector python path/to/server.py -e ROOMS_API_KEY=YOUR_KEY
```

The same applies to any other environment variable that the server reads. If Amara's server also takes the URL of a test API from a variable, she supplies that one with `-e` as well.